**Settle events in Claude Managed Agents (beta)**

Settle events are the four client events that close out work a session has already begun: `user.tool_confirmation`, `user.tool_result`, `user.custom_tool_result` and `user.interrupt`. They matter for sessions that have a budget, which is a hard ceiling on spend priced at public list rates. For as long as the session's list cost is at or over that ceiling, these four are the only events the platform takes. An event that would begin something new, `user.message` for example, fails with a 400 error, and that error names the accepted list.